Adaptation speed is a ticket routing metric that captures how quickly Claude adjusts to new support ticket categories or to changing ticket patterns. To test it, introduce new ticket types and measure how long the model takes to reach satisfactory accuracy on those categories. More than 90 percent is one example of a satisfactory level. The benchmark to aim for is adaptation within 50–100 sample tickets.